A science editor named Ingrid is learning Python and wants Claude to draft a definition, then extend it on request. Her follow-ups keep arriving with no context, because the Anthropic API remembers nothing between requests. A multi-turn conversation needs a message list that grows and is resent whole. Three helpers manage it, with `client` as her API client and `model` as the model name:

```python
def add_user_message(messages, text):
    messages.append({"role": "user", "content": text})

def add_assistant_message(messages, text):
    messages.append({"role": "assistant", "content": text})

def chat(messages):
    message = client.messages.create(
        model=model,
        max_tokens=1000,
        messages=messages,
    )
    return message.content[0].text

messages = []
add_user_message(messages, "Define quantum computing in one sentence")
answer = chat(messages)
add_assistant_message(messages, answer)
add_user_message(messages, "Write another sentence")
final_answer = chat(messages)
```

The list starts empty. Ingrid adds her question, calls `chat`, saves the answer under the assistant role, adds the follow-up and calls `chat` again. That second call carries all three messages to Claude.